Knowing who does what today helps get a business process right, even if roles change. That is the reason Anthropic's Operations plugin gives for asking users to identify the people involved when they document a process. The advice is the tip "Name the people" in the `/process-doc` skill, published in the GitHub repository anthropics/knowledge-work-plugins.